**Removing the last address from the alert list**

*Chatty one, sorry! I'm the only person left in `mail.recipients` on our self-hosted Claude Managed Agents server and I don't want risk detection mail anymore. Can I just delete my address and leave the list blank?*

Don't leave it blank, because the server doesn't start with an empty `mail.recipients` list. Since removing you would stop all risk detection email, remove the whole `mail` section from the settings file instead.

Removing a single address is the right approach when other recipients remain. In that case an administrator takes the address out of `mail.recipients` and applies the change, and the remaining people keep getting email.